Ten MCP server integrations and six analysis skills, where MCP stands for Model Context Protocol, are bundled together in one Claude plugin for life science researchers. The integrations and skills arrive as a single package rather than as separate items. The plugin that holds this set of 10 integrations and 6 skills is Bio Research, found in the Claude marketplace.